How does a font-packaging agent know that a command has finished printing? Its author kept one shell running for Claude's requests and waited for the output stream to close, which never happened: a pipe to a live process doesn't report end-of-file. For the Claude API's bash tool (`bash_20250124`), the application solves this with a sentinel, a unique line echoed after each command. In this Python method, `self.process` is the long-lived bash process:

```python
def execute_command(self, command):
    sentinel = f"__CLAUDE_BASH_DONE_{uuid.uuid4().hex}__"
    self.process.stdin.write(f"{command}\necho {sentinel}\n")
    self.process.stdin.flush()

    output = []
    for line in self.process.stdout:
        if sentinel in line:
            break
        output.append(line)
    return "".join(output)
```

A new sentinel is generated on every call. Reading stops at the first line containing it, and because `break` comes before `append`, that line stays out of the result. A command that hangs still needs a separate timeout.